**Q: I'm skimming the Zoom plugin for Claude and I vaguely remember the Probe SDK only having start and stop calls. Is that all there is?**

No, the list is longer. The Probe SDK reference map in the partner-built Zoom plugin (repository anthropics/knowledge-work-plugins) lists eleven core Zoom Probe SDK methods, drawn from the global and class reference surfaces:

- `requestMediaDevicePermission`
- `requestMediaDevices`
- `diagnoseAudio`
- `diagnoseVideo`
- `startToDiagnose`
- `stopToDiagnose`
- `stopToDiagnoseVideo`
- `releaseMediaStream`
- `reportBasicInfo`
- `reportFeatures`
- `cleanup`

The calls you remember are probably `startToDiagnose` and `stopToDiagnose`, and there is a second stop method, `stopToDiagnoseVideo`. The map gives only the method names, without their parameters or return values.